Henrik runs infrastructure for a game studio whose engineers stream Claude Code responses through a company endpoint. Reviewing the load balancer, he sees that idle connections are still set to close after 60 seconds, and he wonders whether to leave that alone.

His endpoint is Claude apps gateway, which forwards Claude Code requests to Amazon Bedrock and has its own streaming keepalive. Anthropic's worked AWS example for ECS Fargate, which is a reference to adapt and not a supported production deployment, raises the idle timeout of the internal Application Load Balancer (ALB) from 60 seconds to an hour. That leaves a margin above the keepalive:

```bash
aws elbv2 modify-load-balancer-attributes --load-balancer-arn "$ALB_ARN" \
  --attributes Key=idle_timeout.timeout_seconds,Value=3600
```

The value is in seconds, so 3600 is one hour. `$ALB_ARN` is the ARN returned when the load balancer was created.